**Q: My company pushed two plugins to my Claude account. I could switch one off but not the other. Can I at least disable the stubborn one in Claude Code?**

If it's a required plugin, no. On Team and Enterprise plans, an organization can offer the plugins it manages in different ways, and your two were likely set up differently. A plugin that was installed by default can be turned off if you don't need it. A required plugin can't be turned off or removed, and that restriction extends to the terminal: required plugins can't be disabled in Claude Code either.